Imagine a session in the Claude Managed Agents beta capped at $5, written as an `amount` of `"500"` cents. A model request begins while the running list cost is just under that figure and carries it past. The request is not cut short; it completes, since enforcement happens only between model requests, and the total can finish slightly over $5. The session then pauses, goes idle, and reports the stop reason `budget_reached`.